# Decision guide: is a Zoom Cobrowse demo ready to show?

The questions below draw on the zoom-cobrowse-sdk skill, a reference skill in the partner-built Zoom plugin of the anthropics/knowledge-work-plugins GitHub repository. The Zoom Cobrowse SDK lets a support agent view and assist a customer's browser session.

**Does the demo have one kind of user, or two?** If there is only a single generic "session" user, the skill calls the demo incomplete for real cobrowse operations. Split it into a customer role and an agent role.

**Does the agent join the way a real agent would?** In the typical production flow, the agent (`role_type=2`) arrives after the customer. The agent enters the PIN the customer received, the backend validates that PIN along with the session state, and the backend issues an agent JWT (a signed authentication token).

**Which agent interface will be used?** The agent then opens the Zoom-hosted desk iframe. The alternative is a custom npm agent UI, which applies in BYOP mode, short for Bring Your Own PIN.

**Which browser will participants use?** Chrome 80+, Firefox 78+, Safari 14+ or Edge 80+ are the supported options according to the skill. If anyone plans to use Internet Explorer, switch browsers, since it is not supported.

**Will someone refresh the page during the demo?** If so, third-party cookies must be enabled, because reconnection after a refresh depends on them. If a participant is browsing in privacy mode, keep in mind the skill's caution that this mode may limit certain features.